Over 270 tools, grouped into 18+ toolsets: those are the figures that one payroll listing in the Claude marketplace gives for its size. The tools cover companies, employees, contractors, payrolls, tax parameters, filings, payments and embedded UI components. The numbers describe the server for Check, a US payroll infrastructure platform, and they come from Check's own marketplace entry on claude.com.